A table of input and output tokens for a Claude API application can be accurate and still leave part of the spending unexplained. It does not say which requests were charged at more than the standard rate, and it does not say which responses were refusals. Filling those gaps takes two questions during a code-based cost profile. Does any request carry a price modifier, meaning a premium-billed parameter such as `speed` or `inference_geo`? Do many responses finish with `stop_reason: "refusal"`, given that some refusals are billed?